Authority tables in Model Context Protocol (MCP) Working Group charters enumerate decision types and the approvals each requires. SEP-2149, created 2025-01-15 and marked Final, adopted them as a direct response to community feedback about "unclear authority". With a table in place, Working Groups and community members know exactly what can be decided autonomously and what needs escalation. Interest Groups are exempt, because they produce recommendations and not binding decisions.